# Study cards: latency vocabulary for Claude API developers

**Card 1. Latency**
How long the model takes to process a prompt and generate an output. Contributing factors include the model's size, the prompt's complexity, and the infrastructure that supports both the model and the point of interaction. Three ways to reduce it are a faster model such as Claude Haiku 5.5, fewer prompt and output tokens, and streaming.

**Card 2. Baseline latency**
The time to process the prompt and generate the response, with input and output tokens per second left out of consideration. Read it as a general indication of how fast a model is.

**Card 3. Time to first token (TTFT)**
The interval between sending the prompt and the model generating the first token of its response. It becomes particularly relevant when you stream, meaning the response is delivered while it is still being written, and want users to find the experience responsive.

**Card 4. Claude Haiku 5.5**
Model ID `claude-haiku-5-5`. The choice for speed-critical applications, because it has the fastest response times while maintaining high intelligence.

**Card 5. Effort**
The main control over speed and cost on Claude Haiku 5.5. The `low` level is the fastest and also the cheapest.

**Card 6. `max_tokens`**
A request parameter that puts a hard limit on response length. As a latency technique it is blunt, since the API cuts the response off when the limit is reached. It usually suits multiple-choice or short-answer tasks, where the answer sits right at the beginning of the response.

**Self-test.** Which measurement would you watch for a streamed writing assistant? TTFT, because its clock stops when the first token of the response is generated.